**Q: Running Claude Code in Cursor's built-in terminal, I get boxes and smeared characters all over the screen. Is it my font?**

The likely cause is the terminal's GPU renderer. Boxes, smears, and wrong glyphs can appear when Claude Code runs in the integrated terminal of VS Code, Cursor, or Devin Desktop.

To fix it from inside Claude Code, run `/terminal-setup`, which sets `terminal.integrated.gpuAcceleration` to `"off"`. Be aware that the command writes other terminal settings as well. You can also make the change by hand in your editor settings and then reload the window:

```json
"terminal.integrated.gpuAcceleration": "off"
```